At the end of the season, the maintainer of a program-notes writer for community theaters notices a workspace in which nobody on the team seems to work. Retiring it looks harmless.

First she should check whether it's the default workspace of her Linked billing app. Linked billing, in beta on Claude Platform, lets theaters pay for Claude through their own organizations, and requests that use a theater's own access token run in that one workspace. It's shown on the app's **Client authentication** tab in the Claude Console, under the operator service account.

Archiving the default workspace revokes every OAuth token that runs in it, and an archive can't be reversed. From the moment the first customer is linked, the workspace must stay unarchived. Moving the app to another workspace has a separate procedure of its own.